Basic web search tools make an agent do four things before it can respond: make a query, pull the search results into context, fetch full HTML files from multiple websites, and reason over all of that material. Anthropic, in its February 17, 2026 article on dynamic filtering, describes web search as a highly token-intensive task. The company adds that the context pulled in from search is often irrelevant, and that this degrades the quality of the response.